Message content stays out of the logs in this browser research analyst, and developers extending its logging are advised to preserve that property. They are also told to set a retention policy on whatever sink receives the output. What does get written is limited to session IDs, tool names and event types, according to the production notes of the Chat SDK × Claude Managed Agents quickstart.